**Rate limits fill faster than the token counter suggests**

An engineer compares rate limit pressure with an in-house counter built on top-level `input_tokens` and `output_tokens`, and the counter looks short. If the application asks Claude for conversation summaries through on-demand compaction (beta `compact-2026-09-04`, select models), that gap is expected. Each summarization call counts for billing and rate limits like an ordinary request, yet its response shows both top-level fields as zero, since there was no reply. The call's usage is reported in the `compaction` entry of `usage.iterations`, so the counter should add up that list.